`agent_toolset_20260401`, the built-in toolset of Claude Managed Agents (beta), has eight members. Their names are `bash`, `read`, `write`, `edit`, `glob`, `grep`, `web_fetch` and `web_search`. These exact strings are the values used for `name` when a `configs` entry disables a tool or overrides its settings. The last two, `web_fetch` and `web_search`, are not available on Amazon Bedrock.